Up to 8 GB of memory and up to 10 GB of disk: an agent's workload has to fit within those limits in an Anthropic-managed cloud sandbox of Claude Managed Agents, a beta feature. Binaries and packages brought into the container should suit x86_64 (also called amd64) and Ubuntu 24.04 LTS. How much network access the container gets is a per-environment setting, whose two values are `limited` and `unrestricted`. These figures describe `cloud` environments only, not self-hosted sandboxes.